Seed navigation comes by default in the HTML artifact that Claude creates with the algorithmic-art skill, part of Anthropic's anthropics/skills repository on GitHub. The skill uses seeded randomness, and it requires that the same seed number always produce identical output. The artifact's prev, next and random buttons change the seed, which lets users explore variations of the generative art without creating multiple files.